**How to carry files between two Claude code execution requests (Python SDK)**

The code execution tool lets Claude run Bash commands and edit files inside a container that Anthropic hosts. A Messages API request sent without a container ID gets a new container. To keep working with files from an earlier call, take the ID from that call's response and send it as the top-level `container` argument.

```python
client = anthropic.Anthropic()
tools = [{"type": "code_execution_20250825", "name": "code_execution"}]

response1 = client.messages.create(
    model="claude-opus-5-6",
    max_tokens=4096,
    messages=[{
        "role": "user",
        "content": "Write a file with a random number and save it to '/tmp/number.txt'",
    }],
    tools=tools,
)

response2 = client.messages.create(
    container=response1.container.id,
    model="claude-opus-5-6",
    max_tokens=4096,
    messages=[{
        "role": "user",
        "content": "Read the number from '/tmp/number.txt' and calculate its square",
    }],
    tools=tools,
)

print(response2.to_json())
```

Notice that the second `messages` list holds a single new user turn and none of the first exchange. The number is still reachable because it lives in the container's file, and `response1.container.id` points the second call at that container.

The printed JSON includes a `usage` object. Next to `input_tokens` and `output_tokens`, the field `server_tool_use.code_execution_requests` reports use of the tool.

Neither request here includes `web_search_20260209`, `web_fetch_20260209` or a later version of those tools, so time-based pricing applies. Execution time is tracked apart from tokens and has a 5-minute minimum. Every organization gets 1,550 hours a month at no charge, and hours past that allowance cost $0.05 USD per hour for each container.